Starting a chat outside the project is the way to get an animation for anyone working in Claude's new version of projects, which is in beta. The workaround is needed because Claude Science animations aren't available in that version of projects. In the separate chat, the user attaches data that changes over time or asks Claude to run a simulation, then requests the animation.